**Choosing between the two log streams in Claude for Government**

Two different needs map to two different streams in Claude for Government. A record of administrative activity, such as who signed in or whose role changed, comes from the Compliance API, which your tools poll. Per-session tool and telemetry events from the Claude applications travel separately and are delivered to a collector of your choosing. That second stream is the OpenTelemetry export, and you set it up with **Telemetry endpoint** on the Config page.